When speed matters in repricing swap inflows in TRES Finance, there is a batch alternative to one-by-one `setManualFiatValue` calls, but it fits only subtransactions that should all share one unit price. The limit follows from the arithmetic: the new value is `newUnitValue * amount`, with `newUnitValue` given as a Float and the targets given as a list in `ids`. For that case the tres-asc845-swap-reprice-skill for Claude Code advises grouping inflows by asset wherever a uniform per-unit price applies. The mutation in question is `setBatchManualFiatValue`.